**On Claude Sonnet 4.6 the thinking summary opens with lots of detail and then gets thinner. Bug? Also, will the summary always stream live?**

That shape is expected. With `display: "summarized"`, which returns a summary in place of the raw thinking, four models write the first few lines in more detail than the remainder: Claude Opus 4.6, Claude Sonnet 4.6, Claude Opus 4.5 and Claude Haiku 4.5.

Live streaming isn't guaranteed, because timing depends on the model. Some models stream the summary while Claude is thinking, and others deliver it once the reasoning has ended. Claude Opus 5.6 and Claude Sonnet 5.6 belong to the second group: each block's summary arrives after that block's reasoning finishes, and no request setting changes this.